Two kinds of situation call for the user's input during an audit of default-reachable code. If a gate patch will unavoidably alter how some non-default configuration behaves, the user should be asked whether they know about that tradeoff. If a candidate scores high on complexity times exposure yet its path from an entry point cannot be fully traced, work should also pause for a question. Both pause conditions are listed in Default Attack Surface Reduction, stage 1 of the attack-surface-analysis skill in Anthropic's Claude Security plugin.